Formatting is one of the five groups in the earnings-analysis skill's Step 15 quality checklist in anthropics/financial-services. It asks that Page 1 have a summary box and key bullets, that every table carry a source line, and that all figures be numbered and captioned. The estimates table must show old versus new values. The report needs 8-12 charts embedded throughout and should be 8-12 pages long, described as "not too long, not too short."